**Change review: revoking permissions for Claude's Microsoft 365 connector**

The goal of this change is to stop Claude from reading email, Teams conversations and files for work accounts in the tenant. The proposed plan for Microsoft Entra:

```text
Email:  revoke Mail.Read
Teams:  revoke Chat.Read, Chat.ReadBasic, ChatMember.Read, ChatMessage.Read
Files:  revoke Sites.Read.All
Finish: run admin consent again
```

**Email line.** One permission is too few. `Mail.ReadWrite` also allows reading, so it must go, and four more read permissions belong on the list. Expect a side effect: Claude can no longer work with drafts or move or label messages.

**Teams line.** These four permissions cover chats only. Channel messages stay readable unless `ChannelMessage.Read.All` is revoked. Sending is a different set (`ChatMessage.Send`, `ChannelMessage.Send`, `Chat.Create`), which this plan leaves alone.

**Files line.** SharePoint files remain reachable through `Files.Read.All`. The full set blocks file search, folder search, file reads and file write tools for OneDrive and SharePoint. The files revoke on its own leaves email working, with attachments readable through `Mail.Read`.

**Finish line.** Remove it. Consenting again adds back every permission the connector requests and would undo the revokes. Replace it with an inspection of the grant: Microsoft Graph permissions overlap, and the grant may include some beyond those now requested.

Revised plan:

```text
Email:  revoke Mail.Read, Mail.ReadBasic, Mail.Read.Shared, Mail.ReadWrite,
        MailboxFolder.Read, MailboxItem.Read
Teams:  revoke Chat.Read, Chat.ReadBasic, ChatMember.Read, ChatMessage.Read,
        ChannelMessage.Read.All
Files:  revoke Files.Read, Files.Read.All, Files.ReadWrite.All, Sites.Read.All,
        and any other Files or Sites permission in the grant
Finish: check the grant for remaining permissions
```